# Exercise: which of four connectors can offer sign-up with Claude?

Sign-up from a connector lets new users join an application with Claude as they add its connector. For each remote connector below, find what blocks the feature. Assume that prerequisites not mentioned are met.

1. **Atlas** has a published Community listing with one server address.
2. **Beacon** has a Verified listing and asks for a region in Claude before it connects.
3. **Cobalt** has a Verified listing whose **Authentication requirement** is set to something other than **Always required**.
4. **Delta** has a Verified, published listing, but no page where a person lets an OAuth client into their account.

## Answers

1. Atlas has the wrong kind of listing. Being published with a single server address is necessary, but the listing also has to be Verified, and a Community listing doesn't qualify.
2. Beacon's region picker is a form in Claude that precedes the connection, and no such form is allowed. A field for a server URL would fail for the same reason.
3. Cobalt needs **Always required** as its authentication requirement.
4. Delta lacks a permission screen, the page where a person allows an OAuth client such as Claude to access their account with the developer.

## Follow-up question

*Once a connector meets every prerequisite, is the integration stable?*

That isn't guaranteed. Signing in with Claude is a Beta Service: prerelease software that is provided under the Service Specific Terms and the developer's agreement with Anthropic, such as the Commercial Terms of Service. During the beta its endpoints, parameters, and behavior can change, and it might not suit production use.